# Pre-launch checklist for a managed agent's tool permissions

Work through these items before shipping an agent built on Claude Managed Agents, which is in beta. Permission policies are the settings that control which tool calls can run.

**1. The model is supported.** Permission policies work with `claude-haiku-4-5-20251001`, `claude-haiku-5-5`, `claude-sonnet-4-6`, `claude-sonnet-5`, `claude-sonnet-5-5`, `claude-sonnet-5-6`, `claude-opus-4-5-20251101`, `claude-opus-4-6`, `claude-opus-4-7`, `claude-opus-4-8`, `claude-opus-5`, `claude-opus-5-5`, `claude-opus-5-6`, `claude-mythos-preview`, `claude-mythos-5`, `claude-mythos-5-1`, `claude-mythos-5-2`, `claude-fable-5`, `claude-fable-5-1` and `claude-fable-5-2`.

**2. Most tools use `auto`.** With this policy the server determines whether to allow each call, deny it, or ask you. Its checks carry no charge on Anthropic-hosted Claude Managed Agents.

**3. Tools that need human sign-off use `always_ask`.** An `auto` policy can let a call through without approval, so it doesn't satisfy a rule that a person approves every call. To put the whole agent toolset behind approval, set `default_config.permission_policy` on its entry at creation, as in this Python example:

```python
agent = client.beta.agents.create(
    name="Coding Assistant",
    model="claude-opus-5-6",
    tools=[
        {
            "type": "agent_toolset_20260401",
            "default_config": {
                "permission_policy": {"type": "always_ask"},
            },
        },
    ],
)
```

**4. The team knows how long transcripts last.** A session is a stateful resource whose transcript remains until you delete it. Zero data retention (ZDR) isn't available for Claude Managed Agents, apart from self-hosted Managed Agents under Legacy ZDR.